**Can I look up the environment key again later?**

*I ran `cma-server-admin bootstrap` for our self-hosted Claude Managed Agents server. I assume the key is permanent and viewable whenever I need it?*

Neither is true. The command shows the key only once, and the key stops working after 365 days. Its output includes a command that starts a worker, plus these lines:

```text
export ANTHROPIC_BASE_URL='http://127.0.0.1:8400'
export ANTHROPIC_ENVIRONMENT_ID='env_...'
export ANTHROPIC_ENVIRONMENT_KEY='sk-ant-oat01-...'
# key id: 'etok_...'  expires: '...'
```

The three `export` lines are the worker's settings, and the last line gives the key's ID and expiry. Save the key, its ID and its expiry in your secret manager, and replace the key before the 365 days run out.